**Q: I'm reading the hybrid search evaluation in the Claude Cookbook's contextual retrieval notebook. Why does it run some searches and throw the results away?**

Those are warm-up queries. In the Claude Cookbook guide "Enhancing RAG with contextual retrieval" (published September 13, 2024), the Python function `evaluate_db_advanced` sends the first 10 evaluation queries through `retrieve_advanced`, the function that combines embedding search with Elasticsearch BM25 keyword search, and assigns the output to `_`:

```python
warm_up_queries = original_data[:10]
for query_item in warm_up_queries:
    _ = retrieve_advanced(query_item["query"], db, es_bm25, k_values[0])
```

Measurement starts only afterward. The function loops over each k value, `[5, 10, 20]` by default, and computes Pass@k, which checks whether the correct "golden" chunk appears in the top k results. The warm-up calls add nothing to those scores.